Workers in a self-hosted Claude Managed Agents deployment poll the server for work, then run the agent's shell and file tools in sandboxes that you host. To do so, a polling worker needs a credential for the work queue of one environment and for the sessions that belong to it. The admin CLI, `cma-server-admin`, creates this credential along with the environment. Its name is the environment key.